### Detecting a failed notebook edit and comparing versions (Python Agent SDK)

A failed Jupyter notebook edit in the Python Agent SDK is detected through `is_error` on the `ToolResultBlock`, the block that carries the tool's result. The `error` key in the `NotebookEdit` output cannot serve that purpose, because it is an empty string. For a whole-notebook comparison, use `original_file` (before) and `updated_file` (after). For the cell alone, compare `new_source` with `old_source`, which is present for replace and delete. The remaining keys are `notebook_path`, `edit_mode`, `language`, `cell_type` and, when available, `cell_id`.

```python
def notebook_edit_failed(block):
    # block is the ToolResultBlock for the NotebookEdit call
    return bool(block.is_error)
```